**We're rolling out Claude Code and wondering whether to let auto mode send messages for us. Has anyone explained why they hold that back?**

Evan Magnussen, platform engineering manager at Garner Health, has. He set auto mode, the Claude Code setting in which a classifier approves or blocks each action, so that it won't approve messages to other people, such as Slack messages or emails. His reason: "I personally don't like Claude to just act on my behalf when I'm communicating with another person." Anthropic's August 7, 2026 article notes that this adjustment mirrors one by Kai Zhou, a staff software engineer at Nuro, who switches back to interactive mode for work that touches other teams, for instance when Claude Code reviews a pull request on his behalf.